A request for a company's "most recent filing" could point to a 10-K or to a 10-Q, and a foreign private issuer files a 20-F in place of the 10-K. For agents reading SEC data with `edgartools` in Anthropic's Research Desk workshop, the rule is to take the newest 10-K and the newest 10-Q and use the later of the two. Both that rule and the remark about 20-F filers are written in the `edgartools-sec-data` skill in the anthropics/cwc-workshops repository.